The business-pulse skill in Anthropic's small-business plugin lists what it reads from three accounting ledgers. From QuickBooks it takes cash balance, month-to-date revenue, outstanding receivables and overdue invoices. From Xero it takes cash position, receivables and the profit-and-loss (P&L) trend. From Zoho Books it takes bank balances, invoiced revenue and overdue invoices; since there is no P&L endpoint for that read, the revenue line is invoiced revenue and is labeled that way.